The HTML artifact, a styled page shown in the conversation, is the default document format in Anthropic's Small Business plugin. According to the plugin's `shared/document-format.md`, it is what most owners want most of the time, because it is easy to view, easy to share a link to, and involves nothing to download. The file describes Word (.docx) as the fit for owners who print, email attachments or hand-edit before sending. It describes markdown or text as the fit for owners who paste content into their own tools, such as a job board, an applicant tracking system (ATS) or a content management system (CMS).